**Need a test fixture. What does a blocked shell command look like on the stream under `auto`?**

In Claude Managed Agents (beta), when `bash` uses the `auto` permission policy and the server rates a call as high-risk, the denial arrives as an ordinary `agent.tool_use` event. The top-level `evaluated_permission` is `"deny"`, and the `evaluation` object names `auto` as the policy, repeats the denial, and gives `high_risk` as the `reason_code`. Here is one for a command that would wipe a reports directory:

```json
{
  "type": "agent.tool_use",
  "id": "sevt_01pqr...",
  "name": "bash",
  "input": {
    "command": "rm -rf /workspace/reports"
  },
  "evaluated_permission": "deny",
  "evaluation": {
    "type": "auto",
    "evaluated_permission": {
      "type": "deny",
      "reason_code": "high_risk"
    }
  },
  "processed_at": "2026-03-25T14:05:12Z"
}
```